**Simplest rewrite for a property that points back at its parent schema**

*From a newcomer:* My menu-builder tool has a `submenu` property defined as "another menu". Claude's code can't be allowed to call it because of the cycle. Must I spell out every level by hand?

*Answer:* No. Swap the recursive property for a plain `{"type": "object"}` and let its `description` explain the shape you expect:

```json
"input_schema": {
  "type": "object",
  "properties": {
    "label": {"type": "string"},
    "submenu": {
      "type": "object",
      "description": "Another menu: a label plus an optional submenu of this same shape."
    }
  }
}
```

With the recursive `$ref` removed, the Claude API no longer has a cycle to reject with `Circular $ref detected`. The tool can then list `code_execution_20260120` in `allowed_callers` and be used through programmatic tool calling, which needs that code execution version or later.